**How does billing work when Claude thinks several times within one turn of tool calls?**

Every round of thinking shows up on the bill in two forms. It is billed as output when Claude produces it, and then as input for the rest of the turn. This is the cost model for interleaved thinking, the reasoning Claude does after a tool returns and before its next call or answer.

Picture an agent that thinks, fetches a product record, thinks, fetches a supplier record, thinks again and answers. The thinking after the product record is billed as output first and then as input while the turn continues. When you estimate cost for a task with many tool calls, count both parts for each round.